**Troubleshooting spend limit and rate limit calls in the Anthropic Rust SDK**

These entries cover `client.organization()` in the Anthropic Rust SDK (anthropic-sdk-rust). Return types are what awaiting each call produces.

*A search of request logs for `spend_limits/` finds no increase requests.* The Rust chain is `client.organization().spend_limits().increase_requests()`, but the URL does not copy that nesting. The path segment is `spend_limit_increase_requests`, placed straight after `/v1/organizations`. `list(IncreaseRequestListParams)` sends `GET /v1/organizations/spend_limit_increase_requests` and returns `Page<SpendLimitIncreaseRequest>`. `retrieve(IncreaseRequestRetrieveParams)` sends `GET /v1/organizations/spend_limit_increase_requests/{spend_limit_increase_request_id}` and returns one `SpendLimitIncreaseRequest`. The sibling call does use the nested form: `spend_limits().effective().list(EffectiveListParams)` goes to `GET /v1/organizations/spend_limits/effective`.

*The effective spend limits result has an unexpected item type.* Awaiting `client.organization().spend_limits().effective().list(EffectiveListParams)` gives `Page<SpendSummary>`, so code should expect `SpendSummary` items.

*One handler works for denials and fails for approvals.* Both decisions are `POST` requests to `/v1/organizations/spend_limit_increase_requests/{spend_limit_increase_request_id}`, followed by `/approve` or `/deny`, yet they come back as different types. `deny(IncreaseRequestDenyParams)` yields `SpendLimitIncreaseRequest`, and `approve(IncreaseRequestApproveParams)` yields `IncreaseRequestApproveResponse`. Give each outcome its own handling.

*There is no `update` on organization rate limits.* `client.organization().rate_limits()` has a single method, `list(RateLimitListParams)`, which sends `GET /v1/organizations/rate_limits` and returns `Page<OrganizationRateLimit>`. Rate limits for a workspace belong to another resource, `client.organization().workspaces().rate_limits()`, and that one provides `update` as well as `list`.